**The `/model` picker and restricted models**

Claude Code's `/model` picker lists the models an organization allows and hides the restricted ones. Getting access to a restricted model means asking the organization admin to enable it. To keep the notice `is restricted by your organization's settings` from coming back, remove or update the restricted value wherever it was set:

- `--model`
- `ANTHROPIC_MODEL`
- the `model` field of a settings file
- the `model` frontmatter of a subagent, skill, or command